**Finding a JSON validation error from a blocking hook**

When a Claude Code hook blocks an action and the reason shown is its stderr text rather than the reason you put in its JSON, the JSON may have failed schema validation. The debug log is where Claude Code records that failure. This is how a hook behaves when it ends with exit code 2 and prints invalid output: the block stands, and stderr supplies the reason. Printing the same invalid JSON with exit code 0 would be a non-blocking error, unless the hook is one whose failure blocks the action.